A unanimous written consent needs every required director's signature, so one output shows who must sign, with names drawn from the board composition in `~/.claude/plugins/config/claude-for-legal/corporate-legal/CLAUDE.md`:

```
Required signatories (unanimous consent required):
□ [Director Name 1]
□ [Director Name 2]
□ [Director Name 3]
```

The same document notes whether there are no conflicts or a director has a disclosed interest, in which case the user confirms whether recusal or disclosure is appropriate. It also shows the state-law notice rule as confirmed or still to confirm. This is the signatory checklist of `/written-consent`, a skill in the corporate-legal plugin of Anthropic's claude-for-legal repository.